**Telling the Rust MCP client which server to start**

The Rust chatbot client in the Model Context Protocol (MCP) "Build an MCP client" tutorial starts its server itself, so it needs the server's launch command on the command line. Without one, it shows a usage message and quits. For a Python server that command is `python path/to/server.py`, for a Node.js server `node path/to/build/index.js`, and for an executable server just `path/to/server-binary`. Each of these goes after `cargo run --`, as in:

```bash
cargo run -- node path/to/build/index.js
```